A member who has connected a Claude account and messages Claude one-to-one in Slack can't have it use the organization's AWS role, gateway, Google Cloud identity, or authorization server. Such a direct message runs on that person's own claude.ai account. Connections of this kind belong to Claude Tag's Federated agent access, which works in Slack channels, because there Claude acts under the organization's agent identity. The request has to be made in a channel.